**Q: Does turning off `isLocalDevMcpEnabled` mean a user's plugin can no longer run anything on the laptop?**

It doesn't go that far. In Claude Desktop on third-party (3P), `isLocalDevMcpEnabled` set to `false` does stop the local MCP servers in user-added plugins and marketplace plugins, but with two limits. It applies unless Claude Code's own managed settings take precedence over the app's restrictions, and Code sessions can still start the servers of plugins that your organization requires or installs automatically.

The key also leaves other programs running. It doesn't stop these plugins' hooks or, in Code sessions, their language servers, and both of those run programs on the device.